**Q: Out of everything Anthropic tried for self-service analytics with Claude, where did the biggest improvements come from?**

Anthropic's Data Science and Data Engineering team said in June 2026 that its greatest gains came from addressing each of three failure modes, the ones it says cause most errors. The first response is collapsing ambiguity into a single governed answer. The second is making that answer easily discoverable. The third is flagging when either of those has gone stale. The team offers this conclusion whatever route a company takes, and it fits the team's broader position that analytics accuracy is a context and verification problem rather than a code generation issue.